**Q: New to this area. If Doppel sorts alerts automatically, how often does it take down something innocent, and how quickly do real threats get handled?**

Across Doppel's social engineering defense platform, alerts are triaged, meaning sorted and assessed, without an analyst. Anthropic's case study on Doppel gives two measures as of mid-November 2026. False-positive takedowns, cases where something was taken down that should not have been, stayed under 0.1% of the alerts Doppel acted on. Among confirmed mitigations, the median time from request to mitigation was under 30 minutes. That second figure covers confirmed mitigations only.